**Custom tool calls that the Managed Agents server answers itself**

Not every custom tool call in Claude Managed Agents needs a reply from your Python code. For a denied call, the server supplies the answer, so the client skips both executing the tool and sending a result through `client.beta.sessions.events.send`. You recognize this case on the `agent.custom_tool_use` event, where the `evaluated_permission` field holds `deny`.